**Q: What does Dealer.com do with Claude, and wouldn't every dealership's site end up sounding alike?**

Dealer.com managed services, part of Cox Automotive, uses Claude to create SEO-optimized blog posts and landing pages for dealer websites. That content previously took multiple days to produce manually. On sameness, Anthropic's case study says the content maintains each dealership's unique voice and can be tailored for specific audiences. It also draws on Cox Automotive's vehicle knowledge for technical accuracy. The case study's stated result is that Cox Automotive clients are getting marketing content online faster than before.